Exceeding the timeout has two consequences for a Claude API call made with the Anthropic Python SDK. The SDK retries the request according to the `max_retries` setting, and it reports the timeout with a dedicated exception. A batch script that records slow requests can set `max_retries=0` to disable retries and catch that exception, whose name is `anthropic.APITimeoutError`.

```python
try:
    client.with_options(timeout=5.0, max_retries=0).messages.create(
        model="claude-opus-5-6",
        max_tokens=1024,
        messages=[{"role": "user", "content": "Hello"}],
    )
except anthropic.APITimeoutError:
    print("slow request, skipped")
```